# Worked example: keeping copies of artifacts after a Claude organization export

Dana is the Primary Owner of a Claude Team plan and wants local copies of three artifacts. She runs an organization data export and finds that artifacts arrive as a list of links. The export does not carry their text, files, comments, earlier versions, or files uploaded to them. A copy has to come from the artifact itself.

**Artifact 1: a planning board shared with Dana.** She signs in with her active Claude account, which has access, and the link opens. She then exports or downloads the artifact from there, a step that works only where that option is available.

**Artifact 2: a private artifact owned by a former employee.** It appears in the list, since the list covers users' private artifacts. The link doesn't open for her. Being listed gives her no access, and this can happen with private artifacts of current users too.

**Artifact 3: a tracker with saved data.** Dana notices some of its saved data in her export. Anthropic is removing artifacts' saved data from exports, and an export may still include it until the change reaches her organization, so she does not count on finding it next time.

Two more conditions could have blocked her. A link fails when its artifact is no longer available, and links don't open while artifacts are turned off or unavailable for the organization.